Typing from memory, support engineer Elif added her company's ticket server to Claude Code as an HTTP MCP server called `tickets`. Selecting it in the `/mcp` panel now shows `MCP endpoint not found at https://mcp.example.com. Check the URL in your MCP config.` The address looks right to her.

Claude Code shows that message when the server returns `404 Not Found`. On v2.1.219 and later, the message contains only the URL's origin and leaves off the path, so a mistyped path is not visible there. To see the full URL she configured, she runs:

```bash
claude mcp get tickets
```

She compares its path with the MCP endpoint path in the server's documentation. If they differ, she removes the entry and adds it again with the corrected address:

```bash
claude mcp remove tickets
claude mcp add --transport http tickets <correct-url>
```